**I like to know what I'll be asked before I start. What are the reflection prompts in Claude Academy's "AI roles as Delegation outcomes"?**

This lesson from the course "AI Fluency for Creative Work" closes with two groups of questions. The first concerns your touchpoint map, the record of where AI shows up in your practice: did anything in it surprise you, and had you been avoiding looking on purpose? The second concerns the five AI roles (No AI, Consultant, Tool Builder, Co-Creator and Medium). You're asked which role felt most comfortable to claim, which one you would hesitate to say out loud to a client or peer, and what lies behind that hesitation.